To track edits to a museum guide agent's exhibit notes, a developer built a database table that records before-and-after text. It only captures changes made through her own admin screen and misses everything the agent writes during its sessions.

Claude Managed Agents already keeps this record. In a memory store (beta storage that persists across sessions), every mutation to a memory creates an immutable memory version with an ID of the form `memver_...`. The version endpoints serve three purposes: auditing who changed what and when, inspecting or restoring a prior snapshot, and scrubbing sensitive content out of history with redact. In Python, this lists one memory's history, newest first:

```python
versions = client.beta.memory_stores.memory_versions.list(
    store.id,
    memory_id=mem.id,
)
for version in versions:
    print(f"{version.id}: {version.operation}")
```

Past versions might be deleted after 30 days, so longer history needs exporting through the API.